**I heard that skills get wiped when you move to Claude Enterprise. We're upgrading our entire Claude Team organization, so will everybody lose theirs?**

No. What you heard describes a different kind of move. When an individual's personal Claude account migrates into a Claude Enterprise organization through a domain claim, custom skills don't transfer and have to be exported first. A whole-organization migration from Team to Enterprise retains members' skills. There is one step for your admins: the skills reappear only once an admin re-enables them. If members can't see their skills after the Team-to-Enterprise migration, check whether that re-enabling has been done.